"Move your organization to unified Claude" is a Claude Academy collection written for three audiences: Enterprise Owners, admins and security teams. It takes them from their first read to the full rollout of unified Claude, the experience that joins chat and Cowork. The collection is organized as four stages and also has areas for webinars and more resources.